Custom cake inquiries at a bakery need two paths: some messages Claude can answer directly, and others need the shop's pricing function first. The developer wants one check that picks the path.

Anthropic's example support chatbot (Anthropic Python SDK, `claude-opus-5-6`) makes that choice in `process_user_input` by reading the type of the last content block in the response. A `"tool_use"` block is Claude's request that the application run a tool. When the last block has that type, the method runs the tool, records the result and makes a follow-up call to the Claude API. Otherwise it returns the first `"text"` block.

```python
if response_message.content[-1].type == "tool_use":
    ...  # run the tool, call again, return that reply's text

text_block = next(
    (block for block in response_message.content if block.type == "text"), None
)
```

If `text_block` is `None`, the method raises an exception.